Mei runs a translation agency and is the Primary Owner of its Claude Team plan, which is billed monthly. She clicked "Switch to Annual" in the Billing settings, saw a screen with a total cost, and was called into a meeting. Back at her desk, she wonders whether the agency is already on yearly payments.

One step remains. To finish switching a Claude Team plan from monthly to annual billing, the Owner or Primary Owner clicks "Confirm subscription" on the confirmation screen, which is the screen that displays the total cost of the upgrade. The same final click applies when the switch is started with "Switch to Annual plan" on the /upgrade page. Once Mei clicks "Confirm subscription", the agency's new annual Team plan starts immediately.